Ines maintains a volunteer-shift board as an MCP App. Claude could fill and clear shifts on screen until she added a rename action and copied its input description from a server tool. Now Claude uses none of the actions.

These actions are app tools, registered with `app.registerTool` in a view, which is one rendered instance of the app's UI. The `inputSchema` that she copied is a plain object:

```ts
{ name: z.string() }
```

`app.registerTool` can't convert a plain object, whether it is this shape, which server tools take, or JSON Schema. The view responds to `tools/list` with an error, so Claude can't see the view's other tools either.

Ines can pass a schema object from a library that implements Standard Schema with JSON Schema output, such as zod 4.2 or later. To write JSON Schema herself, she uses the `onlisttools` and `oncalltool` handlers instead.